`ANTHROPIC_PROFILE` and the active profile both lead the Anthropic SDK to a configuration profile, a named settings file, but they rank on opposite sides of the Workload Identity Federation environment variables. A name in `ANTHROPIC_PROFILE` loads `<config_dir>/configs/<name>.json` ahead of those variables, and a missing file for that name causes an error instead of a move to the next source. The active profile comes last. It is resolved from `<config_dir>/active_config`, falling back to a profile named `default`.

```bash
# Loads <config_dir>/configs/staging-profile.json
export ANTHROPIC_PROFILE="staging-profile"
```